# Questions and Answers: How litigation-legal Frames a Matter

**What is litigation-legal?**
It is the Litigation Counsel Plugin in Anthropic's GitHub repository anthropics/claude-for-legal, and it helps in-house litigation counsel manage a portfolio of matters. New matters pass through uniform intake and become structured log entries with per-matter history files. Status rollups and deep-dive briefings then read from that log.

**What is each matter triaged against?**
The frame comes from the cold-start interview, which writes a house practice profile with three pillars: risk calibration, landscape and house style.

**Where do settlement authority and reserve triggers belong?**
Both are part of risk calibration, along with appetite, materiality thresholds, disclosure triggers, insurance profile and a severity-likelihood matrix.

**Does the profile record who the company usually faces?**
Frequent adversaries are listed under landscape. That pillar also covers the company, geographies, regulated status, dispute patterns, the outside counsel bench and internal stakeholders.

**What counts as house style?**
It includes the board/audit committee memo format, the reserve memo format, outside counsel directive style, privilege conventions and escalation norms.

**Is a written risk framework needed beforehand?**
No. The interview supplies sensible defaults at every step, a 3×3 severity-likelihood grid being one example, and all of it can be edited freeform. The plugin's README says that for counsel without a written framework, the interview forces the articulation.

**How are the facts and elements of a dispute organized?**
`/litigation-legal:chronology [slug]` builds or updates a chronology from declared document sources and uploads, tagged by significance per matter theory. `/litigation-legal:claim-chart` builds or reviews an element chart with gap detection. That chart is either a patent claim chart (infringement, invalidity or review) or a civil element chart for any cause of action or defense.